Rather than guess what Azure says about her service, a developer building a car-rental damage-report assistant wants to see it before telling Anthropic what to trust.

With Workload Identity Federation (WIF) for the Claude API, the check is to request a sample token from the platform's local endpoint and decode its payload. A v2.0 Microsoft Entra ID token for a managed identity looks like this:

```json
{
  "iss": "https://login.microsoftonline.com/<TENANT_ID>/v2.0",
  "sub": "9f8e7d6c-1a2b-3c4d-5e6f-...",
  "aud": "<APP_ID>",
  "oid": "9f8e7d6c-1a2b-3c4d-5e6f-...",
  "tid": "<TENANT_ID>",
  "azp": "<IDENTITY_CLIENT_ID>",
  "ver": "2.0",
  "exp": 1775527120
}
```

`sub` and `oid` hold the same object ID, `aud` is the audience app registration's ID, `tid` is the tenant ID and `azp` is the identity's client ID. She should read `ver` before writing the federation rule: if it is `1.0`, as with a reused registration that emits v1.0 tokens, claim names and values differ.